# Questions and answers: moving an MCP server to a different authorization server

An HTTP-based MCP server relies on an OAuth authorization server to issue its access tokens. These answers apply to protocol version 2026-07-28.

**Must clients register again?**
Clients that use a Client ID Metadata Document (CIMD), an HTTPS URL that serves as the client ID, do not. The same ID is usable at any authorization server with CIMD support. The new product should support it and signals this with `"client_id_metadata_document_supported": true`. In some products CIMD must be enabled first, or accepted client domains must be listed.

**Can pre-registered credentials carry over?**
No. A client ID and credentials set up in advance, whether shipped in the client or supplied by the user, are tied to the authorization server that issued them. Clients must keep them by `issuer` and never use them elsewhere.

**What does a client try at the new authorization server?**
One that supports both approaches should start with pre-registration, which applies if it already has credentials there. CIMD comes second and covers the most common situation, no prior relationship. With neither available, it should ask the user for a registered client's ID, and the secret if there is one.

**The new product always puts its own identifier in the token audience. What changes?**
The MCP server compares the audience, `aud` in a JWT, with that identifier. The `resource` field of its Protected Resource Metadata, the document that lists trusted authorization servers, stays set to the server's URL.

**Can two MCP servers share one application registration?**
Not when the product's identifier is the audience. That identifier must belong to a single MCP server.